Retrying with backoff is the right reaction when a request for local sessions fails over unreadable tags. All three Claude Compliance API endpoints for sessions on users' machines (Claude Enterprise organizations only) include a `tags` object, and none returns a partial answer if that object can't be read. A list request covering many Claude Code and Cowork sessions fails entirely because of a single such session. The client sees this as a 503 error.